**Q: We'd love for our agent to pick up detailed workflow instructions through MCP, the same way it reaches our other integrations. Is there anything like that?**

There is an extension for it, named Skills over MCP. It provides rich, structured instructions for agent workflows, and those instructions are discovered and consumed through the Model Context Protocol (MCP).

Because it is an extension, Skills over MCP is optional functionality beyond the core protocol. It is opt-in, and both the client and the server must explicitly support it. In the 2026-07-28 specification, clients declare their capabilities on each request and servers declare theirs in the `server/discover` result, which is how the two sides negotiate an extension such as this one.